Apollo.io is a connector listed in the Claude marketplace. Its stated purpose is to find leads by hiring and funding signals, enrich contacts, and manage outreach sequences. The listing describes Apollo as a B2B (business-to-business) sales intelligence and sales engagement platform connected to Claude, and it offers an "Add to Claude" button for the connector.